**What kind of data is off limits for EFS on Bedrock?**

*I'm just reading up on Enterprise Frontier Safeguards for Amazon Bedrock. Is there any type of content it shouldn't handle at all?*

Yes: protected health information (PHI). Enterprise Frontier Safeguards (EFS), which is in beta on Amazon Bedrock, must not be used for any traffic that includes PHI. Having signed a Business Associate Agreement (BAA) with your cloud provider changes nothing here, and the rule applies with or without that agreement. A separate restriction concerns a BAA with Anthropic. A company that has one can't currently get EFS on Amazon Bedrock for its organization at all.